**5 MiB and 10 seconds: serving a Claude Code plugin catalog**

Keep the catalog at 5 MiB or less and make your server answer within 10 seconds. Avoid redirecting from `https://` to `http://`, which fails because any redirect that crosses to another origin has to land on `https://`. Such a redirect also may not point at loopback, link-local or cloud-metadata hosts. Claude Code enforces these rules when it fetches `marketplace.json` from a `url` marketplace source, meaning a plugin marketplace that users add by the file's URL.